`at capacity` is a log line that fails the tunnel client check in a no-gap change to a Claude Enterprise MCP tunnel. In that Docker Compose procedure, a second project, named in `NEW`, starts while the first serves, and you read its client log:

```bash
docker compose -p "$NEW" logs tunnel-client
```

The check also fails when `relay authenticated` doesn't appear. In either case, don't go on to the next step. Remove the new project before another attempt, and undo or correct the edit immediately:

```bash
docker compose -p "${NEW:?}" down
```